**Q: I created a Managed Agents session on Amazon Bedrock with an S3 folder attached and a first message included. The create call succeeded, but the sandbox never came up. Should I resend my message?**

Don't resend it. In Claude Managed Agents on Amazon Bedrock (beta API), a session that has an `s3_mount` or `s3_object` resource treats `initial_events`, the messages sent with the create request, in a specific way. `POST /anthropic/v1/sessions` tries to start the sandbox and does not wait for it, so the session is still created even when the sandbox does not start.

The messages that the session accepted in `initial_events` are kept in that case. To find out what went wrong, look at the session's `session.error` events, which report problems such as a failed mount or copy.